# Worked example: answering feedback on a Claude Design design without a mouse

Priya uses Claude on the web on a Windows laptop. A colleague, Tom, has commented on a design made in Claude Design, which is available on Free, Pro, Max, Ultra, Team, and Enterprise plans (on by default for Enterprise on October 15, 2026, or earlier if an owner enables it).

She presses Tab until she reaches the artifact in the conversation and presses Enter. It opens in the artifact panel beside the chat. Tab would now carry her across the header's buttons and on into the design, and Shift+Tab would bring her back from the design to the header. These keys work for every artifact that opens in the current panel.

Tom's comments aren't reachable on the design yet. Each comment has a marker named after its author, and markers show up only in comment mode. Priya stops on the "Comment" button and presses Space (Enter works too). Focus moves into the design, and the button now reads "Done commenting."

She presses Tab until she reaches a marker named for Tom, then Enter to open it. Space would also open it. Focus lands in the reply field, so she types her answer and sends it with Enter. One Escape closes the comment and puts her back on the marker, and a second Escape ends comment mode.

To check the rest of the feedback, Priya opens "More comment options," the button beside "Comment" in the header, and chooses "Show all comments." Every comment appears in one list, and Enter on a row moves her to that comment.

On a Mac, Return replaces Enter throughout. Claude Slides decks work the same way.